A key is the name under which a setting appears in the YAML settings file of a self-hosted Claude Managed Agents server. Every setting has one, and most have a matching environment variable too. The variable takes priority over the file, and the file takes priority over the default. With the file below and `CMA_LOGGING__LEVEL` set to `debug`, the server logs at `debug`:

```yaml
logging:
  level: warn
```

An unknown key in the file prevents startup, and the error reports where the key is.